**Late or missing Remote Control pushes caused by the phone**

When a push from a Claude Code Remote Control session shows up late or never appears, the phone's operating system may be responsible. An Android phone can hold back delivery, which you address by opening system settings and exempting the Claude app from battery optimization, since aggressive optimization is the cause. An iOS device can either delay a push or suppress it, so look under **Settings > Notifications > Claude**. The iOS features involved are Focus modes and notification summaries.